**Q: Setting up Claude for Financial Services in Claude Code. I think `financial-analysis` goes in before the other plugins. True?**

True. After you add the `anthropics/financial-services` marketplace, the README has you install `financial-analysis` first, since it provides the core skills and connectors. Named agents and vertical skill bundles follow, all with the same `@claude-for-financial-services` suffix. Pick the agents you want.

```bash
# Add the marketplace
claude plugin marketplace add anthropics/financial-services

# Core skills + connectors (install first)
claude plugin install financial-analysis@claude-for-financial-services

# Named agents — pick the ones you want
claude plugin install pitch-agent@claude-for-financial-services
claude plugin install gl-reconciler@claude-for-financial-services
claude plugin install market-researcher@claude-for-financial-services

# Vertical skill bundles
claude plugin install investment-banking@claude-for-financial-services
claude plugin install equity-research@claude-for-financial-services
```